The Zoom plugin, a partner-built Claude plugin in Anthropic's knowledge-work-plugins repository, gives design guidance for Zoom Video SDK macOS apps. Its first rule reads: "Centralize SDK access in a coordinator/service boundary." The plugin's architecture flowchart matches the rule. There, the AppKit/SwiftUI views point to a Session Coordinator, and the only arrow into the Zoom Video SDK for macOS starts at that coordinator.